`contact_center_user_template:read:admin` and `contact_center_user_template:write:admin` are the classic OAuth scopes for Zoom Contact Center user templates. The first has one associated API, Get a user template. The second has three: Create a user template, Update a user template and Delete a user template. They are documented in the classic scopes reference of the Zoom plugin's oauth skill in anthropics/knowledge-work-plugins.